After a rebrand meeting, front-end developer Samir needs to change the button blue that Claude uses for his company's designs. He finds the color in two files and wonders whether one edit is enough.

A design system for Claude Desktop on third-party (3P) stores values twice. `tokens.json` holds the exact colors, text styles, spacing, and corner radius, each with a name and a note on when to use it. `tokens.css` holds the same values as a stylesheet with `:root` variables, text style classes, and `@font-face` rules, and it also loads the fonts in designs.

```css
:root {
  --brand: #0b5fff;
}
```

When Samir edits the `brand` value in `tokens.json`, he should make the same change to `--brand` in `tokens.css`. For a folder added in Settings on 6.6395.0 or later, Claude Desktop can generate `tokens.css` instead, but plugins must always include it.